Caller identity is what a refusal's retry token is tied to on Claude Models on Google Cloud (Google managed) and on Amazon Bedrock, including bedrock-runtime, since workspaces don't exist on those platforms. The same token-based retry discount also runs on Claude Models on Google Cloud (Anthropic managed), Microsoft Foundry, Claude Platform on AWS and the Claude API. On all of them it has beta status under `fallback-credit-2026-07-01`, and its name is fallback credit, a feature of the Messages API.